**Surely blocking uploads by Purview label means shipping the entire file to our server?**

No. File checks, a beta part of Inference hooks for Claude Enterprise organizations, can allow or deny an uploaded file by its Microsoft Purview sensitivity labels (MIP labels) while **Send file content** stays off. The file frame sent to your AI security server holds the file's metadata and sensitivity labels, and it includes the whole file only if an Owner turns that setting on. The `file` event fires in organizations that have **Check files** on.

Mind the scope. File checks cover only some uploads on claude.ai, not every upload or every way content reaches Claude, and they cover less than the hook that governs conversations.